**Why `.ps1` scripts run under Claude Code on a default Windows install**

Scripts and module imports succeed in Claude Code's preview PowerShell tool without anyone editing the machine's execution policy. The reason is that Claude Code launches PowerShell with `-ExecutionPolicy Bypass`, limited to that one process. Enterprise restrictions survive, since a process-scope bypass can't override `MachinePolicy` or `UserPolicy` from Group Policy. Anyone who prefers that the effective execution policy of the machine be honored can set the variable `CLAUDE_CODE_POWERSHELL_RESPECT_EXECUTION_POLICY` to `1`.